**Q: A teammate's snippet uses `OfBetaManagedAgentsAgents` and mine uses `OfBetaManagedAgentsAgent`, no "s". Which one is the typo?**

Neither, since the spelling depends on the SDK version. Go SDK 2.16.0 and earlier call the union field `OfBetaManagedAgentsAgents`, and later versions call it `OfBetaManagedAgentsAgent`. Both refer to the typed variant used to start a Claude Managed Agents session against one specific agent version. With the newer name it looks like this:

```go
session, err := client.Beta.Sessions.New(ctx, anthropic.BetaSessionNewParams{
    Agent: anthropic.BetaSessionNewParamsAgentUnion{
        OfBetaManagedAgentsAgent: &anthropic.BetaManagedAgentsAgentParams{
            ID:      agent.ID,
            Version: anthropic.Int(agent.Version),
        },
    },
    EnvironmentID: environment.ID,
})
```

Check which SDK version each of you has installed and use the matching field name. When you don't need a particular agent version, `OfString: anthropic.String(agent.ID)` is the simpler form.